While reconciling token usage for a market-research product built on Claude Managed Agents, a developer finds an identity starting with `svac_` that nobody recognizes. It has no API key attached, and it is absent from the list of service accounts the team made.

This can be legitimate agent traffic. The Usage and Cost Analytics API (beta) attributes token usage from some Claude Managed Agents sessions to a service account that Anthropic manages, with an ID of the form `svac_...`. That account shows up as the `actor`, the identity a request is attributed to, and `api_key_id` is `null` for its usage. It isn't listed alongside the service accounts an organization creates.

A script that matches actors against the team's own service accounts should expect this unmatched entry. A report limited to specific API key IDs will leave this usage out.